**Q: I keep sending my team links to the Claude Code docs and nobody bites. What should I be sharing instead?**

Share your own work. The Claude Code champion kit, a Claude Help Center guide for engineers driving adoption, calls this behavior "share what you discover": post the prompts, screenshots and small wins from tasks you really did with Claude Code.

Put them where your team is already reading, for example an engineering channel, a standup thread or a pull-request description.

The reason this works better than links is relevance. An example from your team's codebase is more persuasive than external documentation, because colleagues can see precisely how Claude Code applies to problems they have in common with you. Documentation describes what is possible, and your post shows what is working in your environment.